**Which streaming event tells me why Claude stopped?**

*I assumed every event in a streamed Claude Messages API response repeats `stop_reason`, so my handler checks all of them. Is that needed?*

No, only one event type carries the value. `stop_reason` is the field that explains why Claude stopped generating, with values such as `end_turn`, `max_tokens` or `tool_use`. In a stream it behaves like this:

- The initial `message_start` event has `stop_reason` set to `null`.
- The `message_delta` event provides the stop reason.
- No other event provides it.

Narrow your handler to `message_delta` events and take the value from there. A `null` in `message_start` is expected and does not point to a problem with the request.